**Revoked artifact invite in the compliance feed, but no `invitee_user_id`. Why?**

The invitation was withdrawn before anyone accepted it. In the Compliance API feed (`GET /v1/compliance/activities`), a `claude_artifact_invite_revoked` activity records that a member withdrew an artifact invitation for someone outside the organization. Its `invitee_user_id` is the tagged user ID of the outside account that had accepted, so the field is absent when there was no acceptance.

Withdrawing an invitation removes any access that invitation had granted. The activity is recorded in the artifact owner's organization, with the member who withdrew the invitation as the `actor`. Its `role` field gives the access level the invitation granted, for example `reader`.